Sandboxes on a self-hosted Claude Managed Agents server can outlive an agent's `paused` status in three situations. The first is a session that has been terminated, archived or deleted. The second is a worker that has lost contact with the server. The third is a work item that someone force-stopped, an action that code running inside the sandbox can take itself. In any of these cases, you may need to stop the sandbox yourself.